A response longer than 128K tokens from Claude Haiku 5.5 exceeds that model's synchronous Messages API limit, but the Message Batches API can go up to 300k output tokens in beta. The higher ceiling also covers Claude Opus 5.5, Opus 5, Opus 4.8, Opus 4.7, Opus 4.6, Sonnet 5.5, Sonnet 5, and Sonnet 4.6; Claude Fable 5.1 is not listed among them. To get it, the batch request needs the beta header `output-300k-2026-03-24`.